**A Claude Desktop key set that limits what users connect**

To control what users can connect Claude Desktop on third-party (3P) to, one example configuration sets `isLocalDevMcpEnabled` and `isDesktopExtensionEnabled` to `false` and `allowedEgressHosts` to `["*.example.corp"]`. That last key is named `coworkEgressAllowedHosts` on a Claude apps gateway and before version 19.28495.0. The workspace folders `~/Documents/Claude` and `~/Claude/Projects` are allowed. `disableDeploymentModeChooser`, `disableNonessentialTelemetry` and `disableNonessentialServices` are `true`, and `deploymentMode` is `3p`. The organization's UUID goes in `deploymentOrganizationUuid` and its collector in `otlpEndpoint`. Together these values form the Restricted security profile.